# Troubleshooting: you replaced the mTLS certificate and Claude Code requests still fail

This entry is for Claude Code sessions that authenticate to a gateway with mutual TLS (mTLS), presenting a client certificate and key, after new files were written to the same paths.

**What kind of failure is it?** A gateway that turns away the old certificate by resetting the connection or rejecting the TLS handshake prompts Claude Code to re-read the certificate and key files. When requests instead keep failing with an HTTP error after the swap, restart Claude Code so that it loads the new certificate and key.

**Which version is running?** The re-read and retry on connection-level errors requires v2.1.232 or later. Before that version, Claude Code kept the pair it had already loaded until it next applied settings or you restarted it.

**Was the rotation finished when Claude Code looked?** A re-read that catches the files mid-write, for example a certificate that doesn't match the key, leaves the previous pair in use. Claude Code tries the files again on the next failure.

**What does the log say?** In a session started with `claude --debug`, output goes to `~/.claude/debug/<session-id>.txt`. Search it for:

```text
Stale connection — reloaded rotated mTLS client material
```

Finding the line confirms that Claude Code picked up the rotation. Not finding it settles nothing by itself, since a rotation picked up while applying settings produces no such line.